The Carbon Arc MCP Server is a plugin listed in the Claude marketplace under the tagline "Data infrastructure for the AI economy." Carbon Arc describes the server as a data infrastructure layer. By the company's account, it converts natural language questions into real-world signals for decision-making, and it does this by providing access to proprietary data.